At a logistics firm that uses Claude on an Enterprise plan, dispatcher Dele noticed two odd things. A model that a teammate in another department uses was absent from his list, and each new chat opened with identical settings. He was about to report both as bugs.

Both can be administrator choices. On a Claude Enterprise plan, if a model or effort level you expect is missing from the model menu, your administrator may have turned it off for your role. Effort is the setting for how much thinking Claude applies to a response. If every new chat starts on the same model and effort level, the administrator may have configured it that way too. That starting point isn't a lock: Dele can still change both within a chat by clicking the model name next to the send button.